# Five ways a Zoom OAuth token stops working: a comparison

A token that Zoom issued can later be refused for several distinct reasons. The Zoom plugin, a partner-built Claude plugin in the anthropics/knowledge-work-plugins repository, separates them in its reference file `oauth-errors.md`. The five codes below differ in cause and in who can resolve them.

| Code | Message | Cause | Remedy |
|---|---|---|---|
| 4711 | "Refresh token invalid." | The token's scopes do not match the client's scopes. | Compare the two sets of scopes. |
| 4735 | "The owner of the token does not exist." | The token's user ID doesn't exist. | Verify that the `uid` is valid and entered correctly. |
| 4737 | "Can not find the authentication for the access token." | The refresh token isn't found in the DynamoDB table. | Contact Zoom and request to reauthorize the app. |
| 4740 | "The token ID is out of the token tolerance range." | The refresh token was used more than the maximum number of times allowed. | Contact Zoom to reconfigure the tolerance range. |
| 4741 | "The token has been revoked." | Multiple authorizations were performed. | Use the latest valid token. |

Three entries carry extra conditions. For 4735, the user ID is stored in the token's `uid` field, and the error might arise when the refresh token was issued for a user who has since been removed from an account. For 4740, tolerance errors happen with version 7 tokens, and tokens of version 8 and later do not use the tolerance mechanism. For 4741, only the last token issued is considered valid, and the earlier ones are invalidated.

The guidance for 4711, 4735 and 4741 is a check that the developer performs. The guidance for 4737 and 4740 is to go to Zoom.